**Q: OK, I have a prompt template and a list of test questions. How do I actually run them against Claude? All in one go?**

Handle them record by record. In step 3 of the prompt evaluation workflow from the Claude Academy course on Claude with Amazon Bedrock, you take each record of your evaluation dataset (the list of sample inputs) and merge it with the template to form a complete prompt. With this Python template, each question fills `{question}`:

```python
prompt = f"""
Please answer the user's question:

{question}
"""
```

Send each complete prompt to Claude and collect the response, repeating for every record in the dataset. In the course's three-question example, the collected responses were "2 + 2 = 4", oatmeal instructions, and information about the Moon's distance.